**Briefing for reviewers: secrets, files and unsafe values in anthropic-sdk-python**

*Scope.* This briefing covers safety rules that CLAUDE.md, the contributor guide for Anthropic's official Python SDK for the Claude API, sets for code in the anthropics/anthropic-sdk-python repository.

*Secrets.* Three places must stay free of them: exceptions, logs and reprs. The guide names two tools for this. Response bodies from a token endpoint are redacted with `_redact_body`, and tokens are held in `SecretStr`. A reviewer should look at what an error message, a log line or an object's repr could reveal.

*File access in tools.* Careless file I/O is on the guide's list of common mistakes, and it comes with three requirements:

- Reads and writes deal in exact bytes.
- Access goes through `_secure_fs.py`.
- On async paths, blocking work is moved to a thread with `run_sync`.

*Runtime validation.* The default is to have little of it. The guide tells contributors to assume that callers use a type checker, which means runtime checks aren't sprinkled through the code to make up for a missing one. Silent coercion of a value that the types already forbid is also a mistake. Its example is a parameter whose type excludes `None` but whose implementation reads an explicit `None` as "unset". The fix is to remove that workaround.

*The exception.* Security changes the default. Where a wrong value would be a security problem, the code validates explicitly and rejects anything unknown. A reviewer therefore asks two questions about each check: whether a type checker would already have caught the value, and whether letting it through would create a security problem.